Plan a short round of trials when retiring a thinking budget on the way to Claude Sonnet 5.6. Whatever number `budget_tokens` held on a model such as Claude Sonnet 4.6, it has no fixed counterpart on the new model, so a comparison of two or three candidates settles the choice. The first candidate should be `medium`. These candidates are effort levels, which a Messages API request sets in `output_config.effort` alongside adaptive thinking.